The silent-skip check is the third first check in `test-failures.md`, the fictional example triage reference in Anthropic's On-Call Kit. It applies when the report is "tests not running". The procedure is to diff the set of tests executed on the last good build against the set executed on the current build. According to the reference, a shrinking executed set combined with a green pipeline is a skip or filter bug and not a test bug.